The federation rule is the thing to disable if a Microsoft Entra token used with Anthropic Workload Identity Federation leaks. Doing so matters because an issuer that accepts long-lived tokens, for example with `max_jwt_lifetime_seconds: 86400` as Azure managed identities need, lets the leaked token be exchanged for Claude API access tokens over a longer period. The rule also helps ahead of time: a tight match on `oid`, the managed identity's object ID, restricts which identities are able to exchange a token.